**Fallback credit token rejected: "does not belong to this workspace"**

*Claude API, fallback credit beta. The refusal happened in workspace A, and the retry worker runs in workspace B. Same org. Why the 400?*

Being in the same organization isn't enough. The message `fallback_credit_token: does not belong to this workspace` is a 400 `invalid_request_error`, and it tells you that the retry came from a different workspace than the refused request. A fallback credit token, which saves you from paying to cache the conversation a second time when you retry a refusal on another model, has to be sent from the workspace that got the refusal. Route the retry through workspace A in your setup.